The product-legal plugin in Anthropic's Claude for Legal offers `/product-legal:is-this-a-problem`, which gives a fast "is this a problem?" answer to quick questions. `/product-legal:launch-review` performs a full launch review against framework and calibration, and `/product-legal:marketing-claims-review` reviews marketing copy for claims that need work. Setup happens through `/product-legal:cold-start-interview`, which connects the launch tracker and learns calibration. The plugin's outputs are drafts for attorney review.